**Q: I thought schema-enforced tool calls were a beta thing available only on Anthropic's own API. We deploy through a cloud provider, so are we out of luck?**

Strict tool use, the feature where `strict: true` on a tool definition makes Claude's tool inputs follow your JSON Schema, has stable status, and it isn't confined to one platform. It is stable on each of these:

- Claude API
- Amazon Bedrock
- Amazon Bedrock (bedrock-runtime)
- Claude Platform on AWS
- Claude Models on Google Cloud (Anthropic managed)
- Claude Models on Google Cloud (Google managed)
- Microsoft Foundry

So a deployment on AWS, Google Cloud or Microsoft Foundry through one of those offerings can use it. You also need a model that supports strict tool use, such as `claude-opus-5-6`.